Tool errors and protocol errors are the two error channels in MCP (Model Context Protocol), as described in the mcp-builder skill's Node/TypeScript MCP Server Implementation Guide (SDK v2). A tool error is an ordinary tool result marked with `isError: true`, and the model reads it. A protocol error is a JSON-RPC error response. The client application handles it, and the model never sees it.